Should a second model join the pipeline? The developer of a tool that reviews a huge open-source monorepo for bugs sees two shapes on Claude Platform. With an advisor, the working model consults another one; Anthropic measured about 1.4 extra calls per coding attempt, a small gain that may be chance, and a loss on chart reading. With an orchestrator, one model hands parts of the job to subagents on the next model down, up to 25 at a time. On an internal defect-search benchmark, Claude Opus 5.5 with Claude Sonnet 5.5 subagents cost about a third less than Claude Opus 5.5 alone at its default effort, with no measurable loss. That result covers work larger than one context window, which fits this repository; routine work needs measuring first. Multiagent orchestration in Claude Managed Agents configures the orchestrator and subagents, each with its own model.